**When the reference setup changes before the sweep**

Ahead of any comparison of Claude models, effort levels and thinking settings, the reference setup can gain one feature. Repeated timings of a single representative request shape, uncached versus cached, determine whether it does. Those timings are no substitute for the eval, so a project that had the feature switched on by this very search also runs one uncached baseline in its first pass. The feature is caching, and this step of a measured latency search is known as settling caching first.